Three phases describe how most successful Claude rollouts unfold, according to Anthropic: preparing the groundwork for a pilot program, running that pilot, and then extending Claude to the wider organization. A financial firm planning its own rollout can find this sequence mapped out in Anthropic's recommended adoption playbook. It is also the organizing structure of the Claude adoption roadmap, which appears in the guide "Claude for the financial industry."